Reasoning over several data points that explain why a behavior is occurring and who is involved is something Claude does especially well, in the opinion of one security company's founder, who identified Claude 3.5 Sonnet as its model for more sophisticated analysis. His company applies Claude mostly to agentic work: analyzing security alerts interactively, correlating them and resolving them. The founder is Jack Naglieri and the company is Panther, as recorded in an Anthropic case study.